To continue a Claude API conversation after a tool call without a rejection over thinking content, keep the assistant's message intact. The entire message goes back unchanged, and the application's `tool_result` block, holding the tool's output, is added after it. Building the request in that order resolves the 400 `invalid_request_error` stating that `thinking` or `redacted_thinking` blocks in the latest assistant message cannot be modified.